List Events, Send Events and Stream Events are the three session-level event operations in Claude Managed Agents on Amazon Bedrock. Listing and sending share one path and differ by HTTP method, while streaming adds `/stream` to that path:

```
GET  /anthropic/v1/sessions/{session_id}/events          List Events
POST /anthropic/v1/sessions/{session_id}/events          Send Events
GET  /anthropic/v1/sessions/{session_id}/events/stream   Stream Events
```

In each path, `{session_id}` identifies the session whose events are involved.